An unknown user account has appeared on the host that carries Claude's private connection to a wedding-planning app's vendor tools. The developer's instinct is to start reading logs. A shutdown script exists, but it was written for ordinary retirement of the service.

With an MCP tunnel on Claude Platform (research preview), a suspected compromise of the proxy host, the TLS keys or the tunnel token calls for stopping the tunnel stack before anything else. On Docker Compose the breach command is:

```bash
docker compose down --timeout 0
```

A routine teardown uses plain `docker compose down`, without `--timeout 0`, so the developer's existing script differs from the breach step. On Helm, one command serves both cases:

```bash
helm uninstall mcp-tunnel -n mcp-tunnel
```

Stopping is only step one. Detaching the upstream MCP servers and archiving the tunnel follow, and log review happens later, before a replacement tunnel goes online.